An application with several kinds of traffic reports its preserved-thinking results for each kind rather than as one blended figure. Every traffic class gets the same side-by-side set from the Claude API eval: the existing baseline score, the scores of the unfixed and fixed harnesses under `drop_block`, token usage, and a drop count from each of those two `drop_block` runs. On models such as Claude Mythos 5.2, `drop_block` discards reasoning invalidated by a history edit. This layout is the reporting format of the three-arm protocol.